**We already have the Claude Enterprise Analytics API set up. Which calls return claude.ai project IDs that I can feed into project tagging?**

Two, one for each kind of project. For classic projects, call Get Chat Project Usage. For projects in the new projects experience, call:

```
GET /v1/organizations/analytics/projects
```

In both cases the ID is in the `project_id` field. The Analytics API has to be turned on, and you need the `read:analytics` scope.

These calls are not a full inventory. They list projects that had activity in the period that you request, and for classic projects that means chat activity. A project that sat idle during that period won't be returned, so you won't get its ID for the beta project tag endpoints this way.